No cookies and no forwarding headers arrive at an MCP server that is reached through a Claude Enterprise MCP tunnel. A developer who inspects incoming requests won't find `X-Real-IP`, `Forwarded`, any `X-Forwarded-*` header, or `Cookie`, and similar request headers are missing too. Nothing is misconfigured in that case. Those headers are removed, and no new forwarding headers are inserted, by the MCP tunnel proxy.